**Q: I stepped back from being an MCP Maintainer last year. I figured "emeritus" meant I keep my privileges in case I want to jump back in. Is that how it works?**

No, the privileges end. Under SEP-2148 (MCP Contributor Ladder, created 2026-01-15), emeritus is the status that a Model Context Protocol contributor moves to after stepping down from a role. Emeritus contributors are recognized for their past contributions, but they have no ongoing responsibilities and no ongoing privileges.

Coming back is possible. An emeritus contributor may return to active status with abbreviated re-onboarding, which is a shortened version of onboarding. Until you complete that return, do not expect to exercise the privileges of your former Maintainer role.